Embedding Zoom meetings in a desktop Electron app takes the skills `zoom-meeting-sdk-electron` plus `zoom-oauth` from the partner-built Zoom plugin for Claude. For an iOS/Android app written in React Native, `zoom-oauth` stays and the Meeting SDK skill becomes `zoom-meeting-sdk-react-native`. The plugin's `zoom-general` skill, in the anthropics/knowledge-work-plugins repository, lists these pairings as Electron Meeting Embed and React Native Meeting Embed.